To save money, Hana runs her session fleet on virtual machines that the cloud provider can preempt. Her end-of-session script reliably pushes unfinished work to a rescue branch, but after one machine was reclaimed mid-task, nothing was pushed.

Her script is the `post-session` lifecycle hook of a Claude Code self-hosted environment runner (public beta, Team and Enterprise plans). It fires when a session that spawned a child process ends, but it can't fire when the runner itself terminates abruptly, as in a VM preemption or a power loss.

For guarantees against abrupt termination, Hana should snapshot periodically from inside the session with a Claude Code `PostToolUse` hook instead. The two kinds of hook are distinct: Claude Code hooks such as `PostToolUse` run inside the session, while lifecycle hooks such as `post-session` run on the runner, around the session.